**`app.getHostCapabilities()?.downloadFile`**

`app.getHostCapabilities()?.downloadFile` tells an MCP App whether Claude offers downloads where the current view appears. A view is one rendered instance of the app's UI, and downloads aren't available everywhere a view can show up. The script reads the value after `app.connect()` resolves, and repeats the check each time a view starts.

```ts
import { App } from "@modelcontextprotocol/ext-apps";

const app = new App({ name: "Shopping list", version: "1.0.0" });
await app.connect();

if (app.getHostCapabilities()?.downloadFile) {
  // show the export control
} else {
  // offer the content another way, such as text to copy
}
```

When the value is set, the view shows its export control. When it isn't, the view supplies the content differently, for example as copyable text.